**Where "Allow access to the MCP connector" is available**

**Allow access to the MCP connector** is the organization setting that lets an admin turn off Claude's MCP connector, a beta feature for calling remote Model Context Protocol (MCP) servers from the Messages API. Only three platforms offer it: the Claude API, Claude Platform on AWS, and Claude Models on Google Cloud (Anthropic managed). Microsoft Foundry supports the MCP connector in beta but is not among the platforms that have this setting.